# Amazon S3 and Google Cloud Storage compared for a customer-held EFS bucket

Enterprise Frontier Safeguards (EFS) on Claude Platform supports a customer's own bucket on either Amazon S3 or Google Cloud Storage. For an organization that registers the bucket through the Admin API, the sequence is alike on both clouds, and the differences fall at these points.

| Stage | Amazon S3 | Google Cloud Storage |
|---|---|---|
| Send before the customer picks a region | Supported AWS regions, and the check for an AWS organization policy that blocks Anthropic | Supported Cloud Storage regions, and the organization policies to check |
| Collect, besides a new bucket name and its region | AWS account ID | Project number and project ID |
| Get from the Claude Console after registering | Setup file and its commands, with the Amazon S3 setup files available for review first | Terraform file and commands |
| After the customer confirms that they ran the setup | Activate the bucket | Wait 10 minutes for the grants to take effect, then activate |

On both clouds you activate the customer's bucket the way you would activate your own.

A Google Cloud Storage customer also needs to hear about folder paths. Their folders sit under `<organization ID>/<user profile ID>/` rather than directly under `<organization ID>/`. The longer path applies to the access that the customer grants reviewers, to `safeguards-data/slab/`, and to `review-responses/`, the folder where Anthropic reads the customer's responses to Safety Cases.

Two cautions hold whichever cloud the customer uses. The customer's user profile must be set at registration, since it can't be added later and other customers' data can otherwise end up in the bucket. During the beta, the Anthropic account team should be consulted before the bucket is attached.